Questions about deal risk, slip risk or inspecting a forecast concern active pipeline, and the Endgame plugin for Claude includes a skill meant for them as well as for plain requests to review pipeline. It can examine active go-to-market (GTM) pipeline by account, region, segment or time period, or for a rep, a manager or a team. The skill is called pipeline-review.